**I thought Microsoft Foundry was one thing. Does it matter where my Claude model is hosted when it comes to preserved thinking?**

Hosting matters. Preserved thinking is the feature that determines whether Claude can use thinking blocks returned from earlier turns, and Foundry's two hostings list different models for it.

On Microsoft Foundry (hosted on Azure), it is available through the Messages API for Claude Opus 5.5, Claude Sonnet 5.6, Claude Sonnet 5.5, and Claude Haiku 5.5 only. Microsoft Foundry (hosted on Anthropic) lists nine models through the Messages API: those four plus Claude Fable 5.2, Claude Mythos 5.2, Claude Fable 5.1, Claude Mythos 5.1, and Claude Opus 5.6.